Every report that a gym chain's agents produce lands in one shared downloads folder, saved under whatever name each file arrived with. The developer wants a tidier layout and assumes those names can stay.

They can't be used as paths. For files listed for a Claude Managed Agents session, the `filename` field is untrusted. The safe pattern in the Python SDK (beta) gives each session its own folder, names every saved file by its `id`, and shows `filename` only in a printed message:

```python
import os

out_dir = os.path.join("session_files", session.id)
os.makedirs(out_dir, exist_ok=True)

files = client.beta.files.list(
    scope_id=session.id,
    betas=["managed-agents-2026-04-01"],
)
for f in files.data:
    if not f.downloadable:
        continue
    out_path = os.path.join(out_dir, f.id)
    client.beta.files.download(f.id).write_to_file(out_path)
    print(f"Saved {f.filename} to {out_path}")
```

The printed line records which original name belongs to which saved file. Entries that aren't `downloadable` are skipped because the list also holds mounted input files.